**Q: If Claude is working on my buyout model from inside Excel through the add-in, the lbo-model skill has it skip Python altogether, right?**

Right. In an Office Add-in / Office JS environment, the lbo-model skill from Anthropic's anthropics/financial-services repository tells Claude to use Office JS directly through `Excel.run(async (context) => {...})` and not to use Python/openpyxl. Formulas are written like this:

```js
range.formulas = [["=B5*B6"]]
```

Anything that should be a calculation goes into `range.formulas`, never `range.values`, so the rule of formulas over hardcoded numbers still applies. No separate recalc step is needed in this environment, because Excel recalculates the formulas natively in the live workbook.